Every time Aisha, a junior developer, asks Claude Code to touch an endpoint, she pastes the same checklist from a note on her desktop. She wants the checklist stored once and picked up when it is relevant, but she doesn't know what form that takes.

The form is a skill: a folder containing a file named `SKILL.md`. The file has two parts with separate jobs. Its frontmatter, the block between the `---` lines, says when the skill triggers. Its body says what to do.

```markdown
---
name: endpoint-checklist
description: Apply the team endpoint checklist. Use whenever creating or
  modifying an endpoint.
---
# Endpoint checklist
1. Validate request bodies against the OpenAPI schema.
2. Reject unknown fields.
```

Aisha saves this as `.claude/skills/endpoint-checklist/SKILL.md` in her repo. She then asks Claude for endpoint work in several different wordings and confirms that the skill loads each time.